A dream typically runs for minutes to a few hours, with the number of input transcripts driving the duration. The term refers to an asynchronous job in Claude Managed Agents, in research preview, that takes one memory store and 1 to 100 past sessions and produces a reorganized store. For as long as its status is `running`, the dream's `usage` field (`Usage` in C# and Go) updates as work progresses.